**Design note: model fallback and region pinning on the `anthropic` provider**

This note covers self-hosted Claude Managed Agents servers whose `inference.provider` is `anthropic`, the Claude API.

**What fallback does.** A safety classifier can decline a request. With server-side fallback, a different Claude model can answer in that case. The server asks for this behavior by default. Anthropic picks the substitute model, and it might be less capable than the model the agent names.

**The exception for pinned agents.** An agent can fix the region where its inference runs by setting `inference_geo` (written `inferenceGeo` in Java and PHP, `InferenceGeo` in C# and Go). The default fallback request is not made for agents that pin a region. Pinning itself is exclusive to `anthropic`, and under any other provider the server refuses requests that include the field.

**Observability.** Monitoring cannot rely on events, because none reports a fallback. The visible signal is on the session: when a fallback model produced the latest reply, retrieving the session returns that model's ID where the agent's own model ID would normally appear.

**The decision.** Leaving the default in place lets a declined request receive an answer, possibly from a weaker model. A team that wants replies only from the models its agents name sets `inference.model_fallback` to `false` and applies the change. From then on a declined request closes the turn with a refusal, which matches what happens on `bedrock`, `vertex`, `foundry` and `gateway`.

**Maintenance consequence.** No other provider accepts `inference.model_fallback`, so a plan to change providers must include removing the setting beforehand.